The Safety Cases API provides the one exception to a Compliance API exclusion: it returns a flagged message. Apart from that, Anthropic's Compliance API does not include prompt text or model responses from Claude Console, nor from Claude API workloads that authenticate with an API key. The content endpoints, which return chats, files, projects and session transcripts, serve Claude Enterprise data only.